**How a Claude for Manufacturing skill finds, creates and updates a live dashboard**

The Claude for Manufacturing plugin's `live-dashboard.md` lists the tool calls that its skills use for the two live dashboards (Operations Command Center and Quality Register) and tells them to use exactly these. Two tools are involved: `Artifact` for the page and `ArtifactData` for the records stored with it.

1. **Look for the dashboard.** Start with the `## Dashboards` line on the Open work page, where dashboard URLs are kept. After that, call `Artifact` action `list` and match the exact title.
2. **Create it on the first run.** Publish with `Artifact`, supplying the HTML file, `capabilities: {db: {}}` and the fixed `title`. Save the returned URL to the `## Dashboards` line, then `open` the dashboard so that the person sees it and not the Open work page.
3. **Save the link narrowly.** The line is written when a dashboard is first created and replaced if a run has to create a new one. This command leaves every other line and block unchanged:

```
put --block "Dashboards" --entry "<title>"
```

   If the Open work page cannot be written this session, report the URL and say *"The link was not saved to your Open work page: [reason]."* The title lookup will still find the dashboard next time.
4. **Update it on later runs.** Call `Artifact` action `read` with the URL, then publish with the same `url`. The file states that a publish without the read is refused.
5. **Handle records.** Write with `ArtifactData` action `set`, which overwrites by key, or with `batch` for several records, against the dashboard URL. To read history for trends, use `ArtifactData` action `query` or `list` on the collection.